Loading the agent's interface in Zoom Cobrowse, whether that is the agent desk iframe or a custom agent UI, is done with a token for the agent role. That token is created after the PIN has been validated, and it carries `role_type=2`, the value for an agent session. In the cobrowse-sdk skill of the Zoom plugin, kept in Anthropic's knowledge-work-plugins repository, it is called the agent token.